A senior engineer must approve any new automated claims rule before it joins the team's set. He wants to know what information a suggested rule will arrive with, so he can judge it without reconstructing the work.

The fraud-detection skill in Anthropic's anthropics/healthcare repository writes its suggestions to `$FRAUD_OUT_DIR/proposed-detectors.md`. For each deterministic proposal, a detector that fires from SQL alone, the file lists:

- the id, which is the next free dNN number
- the scheme name
- the SQL predicate
- the citation
- the exposure formula
- the false-positive sweep result
- a stub `dNN-*.js` body
- why the existing detectors D1-D22 don't cover it

With these, the engineer can read the query logic, check the public rule it cites, see how exposure is calculated, confirm the clean-claims test outcome and review the starting script.